Page optimizations get drafted in Claude and deployed from Botify, while recurring work is automated with AI workflows. A plugin listing in the Claude marketplace lays out these steps as the way to act on search insights, introducing them with the words "Then act on it". The plugin, tagged "AI search visibility, from insight to action", is Botify MCP.